**Design Note: How Claude Handles Health Data from the Function Integration**

The Function integration (the "Function Health" connector, available to Claude Pro, Max, and Ultra users in the United States) lets members of the Function lab-testing service discuss their results in Claude. Because that information is personal, the integration includes several safeguards, each covering a different path that the data could take.

*Getting in.* No connection exists until the user explicitly chooses to enable the integration. Anthropic's Consumer Health Data Privacy Policy sets out how Anthropic collects, uses, and protects the information.

*Being retrieved.* Access is scoped to the question. For a health-related request, Claude pulls only the data needed to answer that specific question, and the full health record isn't accessed unless it is relevant to what the user asked.

*Moving sideways.* A user may have other connectors integrated with Claude. To keep sensitive health data from being shared with them inadvertently, Claude requires the user's consent for each integration in conversations where Function data is being discussed.

*Reaching model training.* Chats that use the Function integration are not used to train Anthropic's models.

*Carrying forward.* Claude's memory feature makes a distinction here. It is designed so that Claude does not use sensitive health data in future conversations, yet it still keeps the user's areas of concern in mind to inform those conversations.